Comparing several open tabs, copying details from a page into a doc, note, or form, or watching Claude go through a site task one step at a time are all jobs that come up mid-browsing. For these, it helps that Claude can see the current page and click, type, navigate, read, and complete forms without the user leaving the browser window. The place for such work is the side panel of Claude in Chrome, the paid-plan extension, opened from the Claude icon in the Chrome toolbar.